Callers to a pizza chain's voice-ordering line hate pauses, so the developer pays for the quicker serving option on Claude Opus 5.5. One shared config feeds several platforms, and it's being moved to Claude Fable 5.2.

That option is fast mode, set with `speed: "fast"` in Messages API requests. Keep the setting only on a platform or hosting option where fast mode is listed as available for the model being adopted, and re-baseline cost against fast mode prices there. Remove it everywhere else, including in Claude Managed Agents. Claude in Microsoft Foundry is the exception: for deployments hosted on Anthropic, remove `speed: "fast"` and send requests to a `claude-fable-5-2-fast` deployment. The `fast-mode-2026-02-01` beta header isn't needed, although Claude API requests that still send it keep working. On the Claude API, Claude Fable 5.2 fast mode costs $16 USD per million input tokens and $80 USD per million output tokens.